Reading only one rectangular area of a PDF page in Python starts with four numbers: left, top, right and bottom. pdfplumber accepts them as a tuple in `page.within_bbox((100, 100, 400, 200))`, and `extract_text()` then yields just the text in that area. If positions are needed character by character, the REFERENCE.md of the pdf skill in anthropics/skills reads `text`, `x0` and `y0` from the entries of `page.chars`.

```python
import pdfplumber

with pdfplumber.open("document.pdf") as pdf:
    page = pdf.pages[0]
    # (left, top, right, bottom)
    bbox_text = page.within_bbox((100, 100, 400, 200)).extract_text()
    for char in page.chars[:10]:
        print(char['text'], char['x0'], char['y0'])
```